During a move from Claude Desktop to the terminal, a technical writer named Hannah gets this line from Claude Code's `claude mcp add-from-claude-desktop`:

```text
Could not import my server: Invalid name my server. Names can only contain letters, numbers, hyphens, and underscores.
```

The space in `my server` is the problem, since `claude mcp` limits MCP server names to letters, numbers, hyphens, and underscores. Hannah has two fixes available.

She can open `claude_desktop_config.json`, change the name to something like `my-server` or `my_server`, and run the import once more:

```bash
claude mcp add-from-claude-desktop
```

Alternatively, she can leave the Claude Desktop name as it is and register that one server in Claude Code directly, under a valid name, with `claude mcp add` or `claude mcp add-json`.